Resumable Messages (beta) does not extend to batch inference jobs on Amazon Bedrock, on either `bedrock-mantle` or `bedrock-runtime`. A Claude request inside such a job is given no resumption token, the value used to continue a stopped turn, and it is not able to send one. Message threads are also missing on both Bedrock options, whether or not a request has Resumable Messages enabled.